**Building a progress bar for workflow runs in Claude Managed Agents. What do I hook into for steps, completion and failures?**

Everything is in the `workflow_run` namespace. For the run as a whole, `workflow_run.created` marks its creation, `workflow_run.status_running` and `workflow_run.status_idle` report whether it is running or idle, and `workflow_run.status_ended` marks the end and carries the `result`.

For the steps of your bar, use the phase events: `workflow_run.phase_started` and `workflow_run.phase_ended` fire as each phase begins and finishes.

Failures come through `workflow_run.error`, which the server sends in two cases: an error of a run, or a start that it refused. Handle that event from the moment a start is attempted, so that a refused start shows up as an error instead of a bar stuck at zero.